`memory_store` is the session resource type that attaches a memory store to a Claude Managed Agents (beta) session. The store provides the agent with persistent memory across sessions and supports preconditions, versions and redaction. With a self-hosted sandbox, where tools execute in your own infrastructure, the SDK worker syncs a local copy of the store. Attaching a store counts as a session call, so it uses the `managed-agents-2026-04-01` beta header.